The output of infringement-triage, a skill in the ip-legal plugin of Anthropic's claude-for-legal repository, is a flag list with direction. It shows what cuts toward the senior party, what cuts toward the accused, and what is mixed. Claude is told never to conclude and, when uncertain, to flag the point so that the attorney decides. The triage memo is written to the matter folder or the practice outputs folder, with a work-product header applied according to the user's role.